A product manager at a small fitness startup wants trainers and clients to meet face to face inside the company's own phone app, which the team writes in React Native. She asks whether any guidance exists for this kind of build.

The partner-built Zoom plugin in Anthropic's knowledge-work-plugins GitHub repository covers it. The plugin is a Claude plugin for planning, building and debugging Zoom integrations, and its general skill includes a use case titled "React Native Video Sessions." That use case describes a flow for custom mobile video session products in React Native. It lives in the repository at `partner-built/zoom-plugin/skills/general/use-cases/react-native-video-sessions.md`, and it lays out when the flow applies, which skills to chain, and the typical steps from signing a token on the backend to leaving the session.